**Why a site opens in Code but not in Chat or Cowork**

A user of Claude Desktop on a third-party provider (3P) may find that Claude can fetch a page in Code while the same fetch isn't possible in Chat or Cowork. The difference comes from a host list set by the admin. Chat and Cowork restrict web fetch to entries on it, whereas Code can fetch from hosts that aren't included. That list is the `coworkEgressAllowedHosts` setting.